**Q: A colleague says AI-based grading is pointless because the scores aren't perfectly stable. Should we drop it from our prompt evals?**

Your colleague is right about the instability, but dropping the grader doesn't follow. Claude Academy's Claude with Amazon Bedrock course acknowledges that model graders, which use another AI model to assess output quality, can be somewhat inconsistent. This is a general caveat, not one tied to a specific model version. The course still treats them as a starting point for measuring and improving prompts systematically. In its workflow, each test case gets a model-assigned score from 1 to 10, and the average across the dataset tracks prompt performance over time. Keep the grader, and read its scores with that inconsistency in mind.